Tomasz, a C++ contractor building a Linux video wall, needs his program to be told whenever a new picture arrives from a participant and whenever that participant's video starts or stops.

With the Zoom Video SDK on Linux, video comes through the Raw Data Pipe, which delivers YUV420 frames to a delegate object. The Zoom plugin's Linux Video SDK guide shows a class implementing `IZoomVideoSDKRawDataPipeDelegate` with two overrides. `onRawDataFrameReceived` receives each frame, and `onRawDataStatusChanged` reports the state, where `RawData_On` means video started.

```cpp
class VideoRenderer : public IZoomVideoSDKRawDataPipeDelegate {
public:
    void onRawDataFrameReceived(YUVRawDataI420* data) override {
        // Receive YUV420 frame
    }

    void onRawDataStatusChanged(RawDataStatus status) override {
        if (status == RawData_On) {
            printf("Video started\n");
        } else {
            printf("Video stopped\n");
        }
    }
};
```

Tomasz puts his drawing logic in the first method, because Linux has no built-in rendering.